# Questions developers ask about response speed on the Claude API

**What counts as latency?**
It is the time that the model needs to process a prompt and generate its output. Several things affect it, among them how large the model is, how complex the prompt is, and the infrastructure behind both the model and the point of interaction.

**A colleague quoted "baseline latency." What does that number describe?**
Baseline latency covers processing the prompt and generating the response, with input and output tokens per second left out of consideration. Treat it as a general indication of how fast a model is.

**How is TTFT different?**
TTFT stands for time to first token. Its clock starts when the prompt is sent and stops when the model generates the first token of the response. The metric matters most in applications that stream and want users to feel a quick reaction.

**What is streaming?**
With streaming, Claude begins sending its response while the rest of the output is still being produced. People watch the text appear in real time, which can significantly improve how responsive the application seems. The application can also handle each part on arrival, for example by refreshing the screen or by running other work in parallel.

**Is streaming the only lever?**
No. It is one of three main techniques on the Claude API:

1. Choose the right model, which for latency means a faster one that still meets your quality needs.
2. Cut the number of tokens in the prompt and in the output.
3. Stream the response.

**Which term should I use when users complain about staring at an empty screen?**
That complaint concerns the wait before anything shows up, so time to first token is the relevant measure in a streaming application.